To empty a self-hosted Claude Managed Agents work queue from Python after a webhook fires, claim items without blocking, re-claim any that were leased to a dead worker, stop when nothing remains, and let the handler stop each item. The beta work poller covers the claiming through `block_ms`, `reclaim_older_than_ms`, `drain` and `auto_stop`, and `handle_item` services what it yields. `client` is an `AsyncAnthropic` instance authenticated with the environment key.

```python
async def drain() -> None:
    async for work in client.beta.environments.work.poller(
        environment_id=environment_id, environment_key=environment_key,
        block_ms=None, reclaim_older_than_ms=2000, drain=True, auto_stop=False,
    ):
        await client.beta.environments.work.worker(workdir="/workspace").handle_item(
            work_id=work.id, environment_id=environment_id,
            session_id=work.data.id, environment_key=environment_key,
            work_secret=work.secret,
        )
```